**Q: Two questions about Claude Tag name rules. If a Slack channel matches both an auto-join pattern and a blocked pattern, which one wins? And can one workspace opt out of a pattern set for the whole organization?**

The block wins. In Claude Tag, an entry in **Blocked channel patterns** takes priority over an **Auto-join channels** pattern that matches the same channel.

A workspace can't opt out. Every workspace inherits the patterns on the **Slack** page under **Claude's access > Channels**. A workspace's own page can add patterns on top of those, but it can't remove the organization's. On a Slack Enterprise Grid, blocked patterns are reliable only under certain conditions, so you may need per-channel controls there too.